**I'm new to scheduling in the Claude Code Desktop app. I want a code review every workday morning but not on weekends. Is there a ready-made schedule for that, and what else can I pick?**

Yes, pick **Weekdays**. A local scheduled task, meaning one that starts a Claude session automatically on your own computer, has four preset schedules:

* **Hourly** runs the task every hour.
* **Daily** runs it each day at a local time you choose.
* **Weekdays** behaves like Daily and skips Saturday and Sunday.
* **Weekly** gives you both a time picker and a day picker.

For your review, select Weekdays and set the morning time. Local tasks fire only while the Desktop app is open and the computer is awake.